`attachment` is a read-only attribute of `anthropic_external_key`, the CMEK external key config resource in the Anthropic Terraform provider. Through its nested `attached` and `unattached` attributes, it shows whether any workspace uses the config to encrypt its data. Live and archived workspaces both count, because an archived workspace's data remains encrypted under the config, while deleted workspaces are excluded. Only an attached config is used by the encryption path; an `unattached` config is inert and can be deleted.